API access is not controlled by Claude Enterprise Organization settings, and it is not controlled by the identity provider that supplies the company's groups. An administrator who wants to manage API keys or developer access therefore has to go somewhere else. That place is Claude Console, which is operated as an organization separate from the Claude Enterprise one and has an admin model of its own.